Adding members to a classic Claude project one by one can be avoided on an Enterprise plan by sharing the project with a group, a capability currently in beta. Open "Share" beside the project name and enter the group's name in Add people or groups; results marked with a group icon and the word Group are groups. Pick one, set "Can view" or "Can edit", and confirm with "Share". This is possible only after an admin enables "Share resources with this group" in that group's visibility settings.